**Must I edit the reference implementation's source to try `computer_toolset_20260801`?**

*I was about to go hunting for a hardcoded tool version in `computer-use-demo`.*

No edit is needed, because the choice is in the web interface of Anthropic's computer use reference implementation. First choose a model that supports the toolset, for example `claude-opus-5-6`. Then select `computer_toolset_20260801` under **Tool Versions** in the sidebar. The model choice matters: Claude Opus 4.7, Claude Opus 4.6, Claude Sonnet 4.6 and Claude Opus 4.5 support computer use only through `computer_20251124`, which requires a beta header. In the other direction, some models, such as Claude Opus 5.5 on the Claude API, accept only `computer_toolset_20260801` and return a 400 error for earlier versions.